**The `claudeai-proxy` MCP server type in Claude Code**

`claudeai-proxy` is an MCP (Model Context Protocol) server type that only claude.ai connectors use. It does not belong in an entry of your own MCP config. If Claude Code finds one there, it warns that the entry `declares type "claudeai-proxy", which only claude.ai connectors use`. The fix is to remove the entry from your MCP config.